A concrete design spec replaces Claude Sonnet 5's default visual style with the developer's own, and it works reliably because the model follows explicit specifications precisely. The spec can cover visual direction, layout, corner radius, typography, section structure, button hover behavior, and exact hex colors. Two lines from such a prompt for a landing page:

```text
Use 4px corner radius consistently across cards, buttons, inputs, and media frames.

Color palette should stay within this range:
#E9ECEC, #C9D2D4, #8C9A9E, #44545B, #11171B.
```